**Q: Requesting `/v1/organizations/plugins/{plugin_id}/versions/1.5.0` gives me a 400. Shouldn't an unknown version be a 404?**

The Claude Enterprise Plugins API treats those as two different errors. The `{version}` path value must be a version ID beginning with `pluginver_`, so a manifest version string such as `1.5.0` is rejected with `400`. A `404` means the value has the right prefix but doesn't identify a version of the plugin in the path.

The one exception to the prefix rule is the literal `latest`, and only on endpoints that accept it. `GET /v1/organizations/plugins/{plugin_id}/versions/latest` works, while the `/content` download endpoint needs a real version ID. To find the ID for 1.5.0, list the plugin's versions and look at each item's `manifest_version`.